Jobs at a firmware company's test-generation service run for an hour or more. An agent on Claude Opus 4.7 reads driver code, writes tests, runs them and revises, consuming millions of tokens. The developer has been alternating between the `high` and `max` effort settings and wishes for a step between them.

That step is `xhigh`. Anthropic added this effort level on Claude Opus 4.7 on April 16, 2026, and placed it in this position:

```
high  <  xhigh  <  max
```

It was tuned for long-running agentic and coding tasks, meaning tasks of over 30 minutes with token budgets in the millions. The hour-long test-generation runs fit both parts of that description.

To use it, the developer selects `xhigh` as the effort level on the Claude Opus 4.7 requests for these jobs. No beta header was required.